A developer who wants an MCP tool's annotation to differ from one call to the next is asking about something the Model Context Protocol community treats as undecided. Annotations that vary between invocations are called runtime annotations. Whether the protocol should gain them is one of the open questions in the charter of the MCP Tool Annotations Interest Group, a body that evaluates existing and proposed annotations and issues recommendations without making binding decisions.